**I'm filling in a firewall request for SSO on self-hosted Claude Managed Agents. It's just the issuer's hostname, right?**

It can be two hosts. The server fetches signing keys from the host in the `issuer_url` field of the `auth.issuers` entry, and also from the `jwks_uri` host named in the issuer's discovery document. If your network restricts outbound connections, read that document and put both hosts on the request. While you are there, check that `issuer_url` is identical to the `iss` claim in the issuer's tokens, since it has to match exactly.

You can skip the firewall change another way. Set `jwks_file` in the same entry to the path of a JSON Web Key Set file. The server then takes its signing keys from that file and never contacts the issuer.